**Q: I keep seeing "SEP-2164" in MCP discussions. What is it, and is it the rule I should follow?**

SEP-2164 is a Model Context Protocol (MCP) proposal titled "Standardize Resource Not Found Error Code". Peter Alexander authored it, it was created on 2026-01-28, its type is Standards Track, and its status is Final. The proposal settles one question: which JSON-RPC error code an MCP server sends when a client asks for a resource that isn't there. Its answer is `-32602` (Invalid Params).

Treat it as history, though. A Final SEP preserves the design as it was accepted, and later protocol changes are not folded back into it. For binding requirements, check the current MCP specification and its changelog.